**I was told the 5.5 models dropped `computer_20251124` everywhere. We're on Amazon Bedrock, so do we have to rewrite before trying Claude Sonnet 5.5?**

Not on Amazon Bedrock. There, five more models accept the `computer_20251124` version of the computer use tool with the `computer-use-2025-11-24` beta header: Claude Fable 5.2, Claude Mythos 5.2, Claude Opus 5.5, Claude Sonnet 5.5 and Claude Haiku 5.5. The allowance is stated for Bedrock; on the Claude API, Claude Opus 5.5 returns a 400 error for earlier tool versions.

One detail changes if you call Bedrock's InvokeModel API (`bedrock-runtime`). The beta value doesn't travel as a header there. It belongs in the `anthropic_beta` array of the request body:

```json
{
  "anthropic_beta": ["computer-use-2025-11-24"]
}
```